A Message Batch, a group of Messages API requests submitted together, has finished processing when its `.processing_status` equals `'ended'`. From that point a Python application can collect the output. The code loops over the entries, checks each one for a result type of `"succeeded"`, and reads the message content from those that pass. In the Anthropic Python SDK, the entries come from `client.messages.batches.results`, given the batch ID:

```python
from anthropic import Anthropic

client = Anthropic()
for entry in client.messages.batches.results("batch_abc123"):
    if entry.result.type == "succeeded":
        print(entry.result.message.content)
```